The Usage page, found in Claude Enterprise Organization settings, shows who is reaching a spend limit in two ways. "Blocked by a spend limit" lists who is blocked right now, who is near their limit, and the member-days lost this month. Time at limit is reported for all members and also for the top 10% by spend. These figures tell an admin where limits are working as intended and where the most engaged members may need more headroom.